Seeing `null` as a limit's `amount` does not establish that spending is uncapped. It says only that this particular scope has no numeric cap configured, and the effective report is where to see whether a limit still applies. Non-null amounts are in minor units of the organization's billing currency, named by its ISO 4217 code in `currency`. These fields belong to the Claude API's beta `spend_limit` object, which caps metered spend for a single scope and period and carries an `spl_...` ID.